**Q: Terminology check, please. In the EFS requirements, is the "end customer" us, since we're the ones paying for Claude?**

No, it's one step further along. In the Enterprise Frontier Safeguards (EFS) requirements, end customers are your own customers to whom you offer EFS. If you build a product on Claude and offer EFS to a firm that buys it, that firm is the end customer.

Most of what you must do for them depends on whether the offering is promptable or non-promptable. That classification sets which end customers you can serve with EFS and how many user profiles you need. The organization rule applies to both kinds: serve end customers from an external organization separate from your internal one, or from a separate project on Claude Models on Google Cloud (Google managed) or a separate account on Amazon Bedrock.